Sixty days and twelve weeks are the two time spans to remember when reading a contact's engagement in Common Room. The last 60 days is the default window for an Activity query filtered by `contactId`, `activityTime` and `activityIsUserInitiated` true. The last 12 weeks is the span of the visit total in `recentWebVisitsNumber` and the top 5 pages in `recentWebPages`. For the contact's own activities in newest-first order, as opposed to those of the user's team, there is `recentActivities`. The Common Room plugin's contact-research skill describes all of these.